**A customer mentions a cap on spending**

If someone using an app with Linked billing asks its developer about a ceiling on what can be spent, the relevant topic in Claude Platform OAuth is spend caps. Customers of such an app see these caps, which is why learning about them helps the developer give support. Any answer given should take the beta into account. Claude Platform OAuth, as a prerelease Beta Service, can change how it behaves, and production use might not be a fit for it.